A cloud architect at a bank has to decide where the company's new AI agents should run, and her team already has everything on one large cloud provider. Justin Spratt, Executive, AI Partnerships at Quantium, an Australian AI and data analytics company, described Quantium's approach in a Q&A with Anthropic. Quantium had moved to building agents natively on hyperscaler platforms, meaning large cloud providers' platforms, such as Amazon Bedrock and Google Agent Platform. There, he said, it uses a model garden and deploys Claude models from it. Spratt called part of the reasoning pragmatic: enterprises default to whatever cloud they're already in, and the hyperscalers are putting real funding behind making agent workloads easy to spin up on their infrastructure.